The earnings-analysis skill, part of Anthropic's financial-services repository, separates earnings updates from initiation reports by turnaround, scope and focus. It gives an earnings update a turnaround of 1-2 days, a scope limited to quarterly results and a focus on what's new. An initiation report, by its account, takes 3-6 weeks, has the complete company as its scope and focuses on everything.